**Who gets a browser for Claude in Cowork**

In an Enterprise organization, an admin turns on the browser that Claude uses for web tasks in Cowork. For Pro, Max, Ultra and Team, Anthropic's changelog described a rollout that was in progress at the time of the announcement. The feature lives in the Claude desktop app and is Cowork's built-in browser, introduced in the entry "Claude gets its own browser in Cowork."